A restaurant menu app tags dishes as starters, mains or desserts. The job is tiny, so the developer's shared request builder has always switched reasoning off. She now wants to try the tagger on Claude Fable 5 with this setting left in place:

```
thinking: {"type": "disabled"}
```

That line has to go. When Claude Fable 5 and Claude Mythos 5 launched on June 9, 2026, `thinking: {"type": "disabled"}` was not supported on either model. Adaptive thinking was always on, and it was the only thinking mode that the two models offered, so there was no off switch to set.

The fix is to make the request builder aware of the model: for `claude-fable-5` or `claude-mythos-5`, it leaves out the disabled setting. Her plans for the tagger should assume that adaptive thinking is active on every request to these two models.